No PDF-specific response format has to be parsed after asking Claude about a document through the Messages API. The reply is an ordinary assistant message. To display the answer, read the blocks of type `text`, which sit in the `content` array. To learn how many tokens the request consumed, read the input and output counts, which appear under `usage`. In one sample call to `claude-opus-5-6`, that part of the reply looked like this:

```json
"usage": {
  "input_tokens": 45000,
  "output_tokens": 300
}
```